**Q: My understanding is that Amira makes no calls to a public language model while a student is in a session. True?**

A: That matches what Amira Learning says. Ran Liu, its Chief AI Scientist, stated in Anthropic's case study that "Amira never does public LLM inference during student sessions," meaning the reading tutor does not run a public large language model while a student is using it. Liu added that the company is "fully FERPA-compliant and committed to protecting student data" and that it does not send identifiable information to any external machine learning services.